The `screen-deal` command, part of the private-equity plugin in Anthropic's anthropics/financial-services repository, relies on a skill named `deal-screening`. Its instruction tells Claude to load that skill and then quickly evaluate an inbound deal, measured against the fund's investment criteria:

```
Load the `deal-screening` skill and quickly evaluate an inbound deal against the fund's investment criteria.
```

The repository's README states that its agents draft analyst work product for review by a qualified professional and do not make investment recommendations.